**Worked example: a library assistant with the Python tool runner**

A library wants Claude to answer questions about where books are shelved. The shelf data is available to a Python function, so the job calls for tool use (function calling), in which the model's response asks for a function to be called and the result is returned to the model.

```python
import anthropic
from anthropic import Anthropic, beta_tool

client = Anthropic()


@beta_tool
def find_shelf(title: str) -> str:
    """Find the shelf that holds a book.

    Args:
        title: The title of the book
    Returns:
        The shelf label.
    """
    return "Shelf B4"


try:
    runner = client.beta.messages.tool_runner(
        max_tokens=1024,
        model="claude-opus-5-6",
        tools=[find_shelf],
        messages=[{"role": "user", "content": "Where is Middlemarch?"}],
    )
    for message in runner:
        print(message)
except anthropic.APIError as error:
    print("Request failed:", error)
```

No schema is written by hand here. The Anthropic Python SDK's `@beta_tool` decorator produces the tool schema from the signature and docstring of `find_shelf`, which remains a pure Python function.

The runner comes from `client.beta.messages.tool_runner`, in the client's `beta` namespace. Each pass through the `for` loop sends one API request. When a response contains a call to a tool in the `tools` list, the runner executes that tool itself and delivers the result to the model on the following iteration. If the first response calls `find_shelf`, the string `"Shelf B4"` therefore goes back with the second request.

Since requests are sent during iteration, the `try` block encloses the loop. The SDK raises a subclass of `anthropic.APIError` when it can't connect to the API and when the API answers with a 4xx or 5xx error response, so the single `except` clause covers both kinds of failure.